**We pin every tool version and rarely touch it again. Any reason `axt-verify` can't stay pinned forever?**

Yes: the signing keys are part of the release. `axt-verify` is Anthropic's verifier for the Access Transparency transparency log (in beta), and it has to know which keys may sign the log's checkpoints, the short statements that commit to the log's contents. Every release has one or more of those keys built in, taken from Anthropic's published key fingerprints. It never asks the API which key to trust.

A pinned binary therefore keeps trusting the same keys. When Anthropic rotates a key, move your pin on the switch date to the release that carries the new one. `axt-verify version` prints the release you currently run.